Priya, a backend developer at a logistics firm, asks Claude Code for a cloud review of her feature work. The review never starts, and she reads this instead:

```text
Could not find merge-base with main. Pass the base branch explicitly (e.g. `/code-review ultra develop`) or make sure you're in a git repo with a main branch.
```

She was starting an ultrareview, which `/code-review ultra` and the `claude ultrareview` subcommand both launch. An ultrareview examines the diff between her branch and a base branch, and that diff needs a merge-base, meaning a commit the two branches share. When `git merge-base` finds none, Claude Code refuses before the cloud session starts. The exception is a clone that Claude Code can verify is complete and that has at least one branch, where it reviews every tracked file instead. If another branch is Priya's real base, she passes it with `/code-review ultra <branch>`.